The `Authorization` header carries the API key in the Claude API's example call for Create a Telemetry Destination, the request that registers an OpenTelemetry collector for an organization. The key goes in as a Bearer token, read from the `ANTHROPIC_API_KEY` environment variable. Two more headers accompany it: `Content-Type: application/json` marks the body as JSON, and `anthropic-version` is set to `2026-10-21`. This applies to requests sent to `api.anthropic.com`; Claude Platform on AWS and Google Cloud (Anthropic managed) authenticate differently.

```bash
-H 'Content-Type: application/json' \
-H 'anthropic-version: 2026-10-21' \
-H "Authorization: Bearer $ANTHROPIC_API_KEY"
```